An aquarium hobby app answers questions like "What water temperature suits this shrimp species?" One number is wanted, but the search results arrive full of unrelated forum chatter, and all of it takes up room in the context window, the text that Claude reads while answering.

Dynamic filtering in the Claude API's web tools addresses this. Claude writes and executes code that filters search results before they reach the context window, which improves both accuracy and token efficiency.

Two conditions apply. The model must be Claude 4.6 or later, a group that includes the Fable and Mythos models. The tool version must be `web_search_20260209`, `web_fetch_20260209` or later. This declaration meets the second condition:

```json
{ "type": "web_search_20260318", "name": "web_search" }
```